Claude Models on Google Cloud (Google managed) remained available after the Anthropic managed offering became generally available on October 22, 2026. According to Anthropic, it remains the best choice for three kinds of customer: those who need Google Cloud as the data processor, those with strict regional data residency requirements, and those who want native Google Cloud integrations like Model Armor or Agent Engine.